**Q: We're about to pilot Claude Desktop on our own cloud instead of Claude Enterprise. There are so many settings. What should we decide first?**

Four decisions affect a Claude Desktop on 3P (third-party provider) pilot most:

1. Which provider to use.
2. How configuration reaches devices.
3. How users authenticate to the provider.
4. What users can import: open import, or `allowedOrganizationUuids` set to your organization's ID.

For the provider, the options are Amazon Bedrock, Google Cloud's Agent Platform, Microsoft Foundry, or your own LLM gateway. Weigh your existing cloud agreements and identity setup, who processes conversation data, native web search, data residency options, and public sector needs.